The Contract Reasoning skill in Anthropic's Claude for Healthcare plugin pauses exactly once per question. It first converts the user's question into a research brief and displays a plan that shows how it read the question and what it will read, then waits for the user's go. Once the user confirms, the reading proceeds silently. The result appears in chat in two parts: the judgment calls come first, followed by the answer, which has a quote behind every claim.